Consent comes before any incident history is read in Anthropic's oncall-kit. The user picks 30, 60 or 90 days and can exclude a channel, a specific incident or a time range. In the same message Claude lists its reading material (pager history, incident threads and alert traffic in named channels, postmortem docs the user identifies) and promises not to quote individuals or go beyond those channels. Exclusions are absolute, and a shortfall against the agreed window must be reported rather than hidden. This step opens Mine, Phase 1 of the `oncall-setup` skill.